**Five retries for one message, two for the rest**

One Claude API call in a Python program may deserve more persistence than the others. A client built with no retry setting retries up to two times, and the call below raises that number to five for itself alone:

```python
from anthropic import Anthropic

client = Anthropic()

client.with_options(max_retries=5).messages.create(
    max_tokens=1024,
    messages=[{"role": "user", "content": "Summarize this week's notes"}],
    model="claude-opus-5-6",
)
```

To go the other way and stop retrying on every request, create the client as `Anthropic(max_retries=0)`. Both forms use the Anthropic Python SDK's `max_retries` option.